**Can my service pick a Claude model when it runs, based on what the job needs, rather than me choosing one up front?**

Yes, selecting a model by capability at runtime is one of the jobs of the Claude Models API. It tells you the context window of a given model, whether that model supports vision, thinking or effort, and which models support a particular feature. A job that needs structured outputs could collect its candidates like this in the Python SDK, where `client` is your API client:

```python
candidates = [m.id for m in client.models.list()
              if m.capabilities and m.capabilities.structured_outputs.supported]
```

The `m.capabilities and` guard is there because `capabilities` can be `None`.